Results that stay downloadable for 29 days after a job is created have to be stored somewhere during that time. Claude batch jobs work this way: many Messages requests go in together, run asynchronously, and are read back later. That combination of 29-day retention and required asynchronous storage is why the Message Batches API, served at `/v1/messages/batches`, is ineligible for zero data retention, abbreviated ZDR.